**Where a prompt ends up under Enterprise Frontier Safeguards**

Following a single request shows how storage works in a Claude Platform workspace that uses Enterprise Frontier Safeguards (EFS), which is in beta.

The request's prompt, the response, and the model's reasoning make up what EFS calls Sealed Safety Data. Anthropic encrypts it in its own format and sends it to the location set by **Sealed Safety Data storage**, which has to be your bucket. An engineer with full access to that bucket still can't read the contents.

Readable material takes a separate path. **Safety Case and Transcript storage**, an optional setting, tells Anthropic where to send Transcripts and Safety Cases for your team. One bucket can serve both settings, in which case it holds unreadable sealed data alongside items your reviewers can open.

Timing affects the first path, because a bucket selection may not be in force the moment you save. Before it takes effect, the destination depends on the workspace:

- **Most workspaces:** Sealed Safety Data might be sent to Anthropic-managed storage. This includes newly created workspaces, and it holds even when the organization has a Legacy Zero Data Retention (ZDR) arrangement.
- **An existing workspace on Legacy ZDR that gets its first bucket as EFS is turned on:** Anthropic retains no more of that workspace's data than on Legacy ZDR.

The signal to look for is a new object in your bucket under `slab/` or `safeguards-data/slab/`. Until 10 minutes have passed since the first one arrived, restrict the workspace to test requests that contain no sensitive data.